**"Thinking is disabled," but the request never said `disabled`**

A Claude Sonnet 5.5 request includes an effort `system` message and comes back with a 400 saying that effort cannot change when thinking is disabled. Nothing in the body reads `"disabled"`. On this model the trigger is `thinking: {"type": "between_tools"}`. Either of two edits lets per-message effort (Claude API, beta) go through: replace the setting with `thinking: {"type": "adaptive"}`, or remove `thinking` from the request.